Every 30 seconds, a bot built on one pattern in the Zoom plugin's Meeting SDK Linux guide has an AI look over the accumulated transcript for three things: `extract_action_items`, `detect_decisions` and `identify_blockers`. The transcript is built up line by line in the form "speaker: text", and each analysis is kept as an insight. At the end of the meeting, the context and insights become a summary that is stored and sent out:

```cpp
void onMeetingEnded() {
    std::string summary = ai_client.summarize(meeting_context, meeting_insights);
    save_to_database(meeting_id, summary);
    send_email_summary(participants, summary);
}
```

This pattern is the guide's AI Meeting Assistant.